As private markets take up a larger part of client portfolios, advisors need easier ways to navigate complexity, according to one company quoted on Anthropic's page for Claude for Financial Advisors. Its answer is to connect its data through Claude, which it says helps convert investment intelligence into insights that can be acted on. The company, which pairs a comprehensive marketplace with data and infrastructure for managing specialized investments, is iCapital.